Five inspectors join a licensing bureau on Monday, and the bureau's organization has no room for them. It is Friday afternoon. Keiko, the tenant administrator, knows the shared purchase has places left over and wants to know how to hand them out and how long she will wait.

In Claude for government, she changes the **seat allocation**, the number of seats that an organization holds from its billing account's pool. She opens the **Seats** page in the tenant admin portal, edits the number fields under the bureau's name, and clicks the **Save** that belongs to that organization. The change takes effect immediately. A save can be refused, for example when the account's organizations would together exceed the pool for a tier. If the account shows **Managed by** and an organization's name in place of number fields, that organization's Primary Owners manage the seats.